Personal Finance setup in Claude (beta, US only, Pro, Max, and Ultra plans) follows these steps:

1. Open "Personal Finance" in the side menu, hovering over More if it isn't visible.
2. Select "Get started," choose goals or skip them, and select "Continue."
3. Select "Link accounts with Plaid." Plaid is the network that connects Claude to banks.
4. Review the access on "Connect Plaid to Claude" and select "Continue."
5. In Plaid, choose the bank, sign in, and choose the accounts to share.
6. Back in Claude, wait for the accounts to show, then select "Link another account" or "Done."